A defender's team that already knows the limits and prices of Claude Fable 5 can reuse those numbers when it plans for Anthropic's cybersecurity offering of that generation. The offering is the same model, so its specifications and pricing match. The team does have one extra requirement to meet, which is verification of its organization through an Anthropic verification program. The verification-gated offering, intended for defensive cybersecurity work, is called Claude Mythos 5.